**Briefing for team leads and admins: Cowork plugins**

*The announcement.* Anthropic added support for plugins to Cowork. With a plugin, a user combines any skills, connectors, slash commands, and sub-agents into one bundle, and that bundle makes Claude a specialist for the user's role, team, and company.

*What a team controls.* A plugin is where people record how they like work done, which tools and data Claude should draw on, how critical workflows should be handled, and which slash commands are exposed. Anthropic says the result is better and more consistent outcomes for the team.

*The case Anthropic makes to managers.* In Anthropic's account, Claude becomes a cross-functional expert as a team builds and shares plugins. The context that people share "gets baked into every relevant interaction," the company wrote, "so leaders and admins can spend less time enforcing processes and more time improving them."

*Who could use it at launch.* All paid Claude users had access on the day of the announcement. The feature was released as a research preview.

*The limit on sharing at launch.* Plugins were then saved locally, on each user's own machine. Anthropic described stronger support for sharing and managing plugins across an organization as still to come, in the weeks ahead, and it named private plugin marketplaces as one part of that planned support. A lead reading Anthropic's claims about shared context should keep that timing in view: at the announcement, the improved org-wide support had been promised and had not yet arrived.